**How do I watch what a Managed Agents session is doing as it happens? Is there an endpoint I can keep open?**

There is: Stream Events, part of the beta Managed Agents API. On the Claude API you make a GET request to the session's stream URL, putting the session's id into the path:

```
GET https://api.anthropic.com/v1/sessions/$SESSION_ID/events/stream
```

Replace `$SESSION_ID` with the id of the session you want to follow. It corresponds to the `session_id` path parameter, which is a string. What comes back is a series of server-sent events, each describing something in that session, such as a user message, a custom tool call by the agent, or a thread status change. If the session is deleted, a `session.deleted` event ends any active stream and no further events are emitted for it.